**Structuring the message after a script fails in a slash command**

After a script fails, the user of a Claude Code slash command can be told the event, its consequences, the way back and where to get support. Those needs map to the headings WHAT HAPPENED, WHAT THIS MEANS, RECOVERY STEPS and NEED HELP?. The script is executed with the !`...` syntax, and `if [ $? -ne 0 ]` detects the failure. The closing part of the sample message reads:

```markdown
  NEED HELP?
  - Check troubleshooting guide: /help troubleshooting
  - Contact support with error code: ERR_OP_FAILED_001
```

This structure is the "Error Recovery Guidance" pattern in `documentation-patterns.md`, from the command-development skill of Anthropic's plugin-dev plugin.